A flow cytometry specialist who moved into sequencing measured surface proteins alongside RNA in the same cells. The protein readings look noisy, and he isn't sure how far to trust them.

The scvi-tools troubleshooting guide in Anthropic's Bio-Research plugin has an entry for noisy protein signal in totalVI, the model it uses with CITE-seq protein data. It recommends working with denoised protein values, which come as the second output of `model.get_normalized_expression(return_mean=True)`. It also recommends checking the isotype controls, found as names containing "isotype" in `adata.uns["protein_names"]`. These controls should have low expression, so the loop prints each one's mean from `adata.obsm['protein_expression']`.

```python
_, protein_denoised = model.get_normalized_expression(return_mean=True)

for i, name in enumerate(adata.uns["protein_names"]):
    if 'isotype' in name.lower():
        print(f"{name}: mean={adata.obsm['protein_expression'][:, i].mean():.1f}")
```